**The Claude API says my retry doesn't match, but the bodies are identical**

*I've diffed the refused request against the fallback credit retry three times. Same body. Is the check buggy?*

Diff the `anthropic-beta` headers next. The match for a fallback credit token (beta, `fallback-credit-2026-07-01`) can fail when a beta appears on just one of the two requests, and the error message is the same one that a body difference produces. That makes a header mismatch look like a body problem. Put the same set of betas on the original request and on the retry.

The second thing to rule out is your own code dropping thinking blocks. Confirm that nothing in your pipeline strips them out before the retry is sent.